Validating correctness and normalizing units as data passes between Model Context Protocol (MCP) clients and servers needs some way to be implemented, and interceptors are one possible path. That possibility is the reason the MCP Scientific Computing Interest Group, which explores MCP use in scientific and engineering workflows, counts the Interceptors WG (working group) among its related groups.